**I typed three prompts by hand and my Agent Skill fired each time, but that feels flimsy. Is there a more thorough final check for the description I ended up with?**

Yes. Write 5-10 fresh queries that played no part in tuning the description, and run them through your trigger eval script, the one that sends each query to the agent several times and computes how often the skill was invoked.

Mix both kinds of query. Should-trigger prompts are ones where the skill ought to load, and should-not-trigger prompts are ones where it ought to stay unused. With three runs each as a reasonable start, a should-trigger query passes when its trigger rate is above the threshold (0.5 is a reasonable default), and a should-not-trigger query passes when its rate is below it.